**Code review: timing keys in a Claude Desktop bootstrap response**

The change under review edits the JSON that our bootstrap server, the HTTPS endpoint that configures Claude Desktop for each user, returns in the nested `bootstrap-config-v2` format:

```json
{
  "bootstrap": {
    "relaunchEnforcementHours": 0
  }
}
```

**Comment 1: the path.** Releases before 1.46388.1 read the restart window from `bootstrap.relaunchEnforcementHours` and don't read the `lifecycle` path. Our fleet has updated past that release, so the value has to move. In the nested format both timing keys sit under `lifecycle`. The flat format keeps its key name unchanged.

**Comment 2: the value.** In Claude Desktop 20.12914.0 or later, the automatic relaunch that follows a restart-requiring change waits up to six hours for a command running in the foreground of a Terminal tab, an upload, unsaved work in an artifact, or an import or export. A Mac can wait up to six further hours for a locked keychain. Time asleep isn't counted, and the changed settings are delayed for as long as the relaunch is. A value of `0` removes all of these waits but gives users no time to finish. Unless that is intended, keep the default of 24.

**Suggested version:**

```json
{
  "lifecycle": {
    "relaunchEnforcementHours": 24,
    "configRecheckIntervalMinutes": 10
  }
}
```

`relaunchEnforcementHours` sets the restart window, and `configRecheckIntervalMinutes` sets how often running apps check for a new response.

**Comment 3: testing.** Look at the test device's profile first. When a profile sets only app-behavior keys, the app can take these keys from the profile alone and ignore what the response says.